**Reported results of Anthropic's buying agent**

Anthropic's buying agent, built on Claude Managed Agents, was holding thousands of conversations a day, around the clock, when Carl Johnson reported on it on September 30, 2026. Johnson, a sales development leader at Anthropic, compared the customers that the agent escalated to the sales team with leads from the old Contact Sales form. The escalated customers turned into opportunities more than twice as often, and they closed about five days faster.